A hardware maker is accused of using a supplier's confidential design. Its counsel hears two stories internally: someone at the supplier emailed a drawing by mistake, and the engineers say they worked the design out by taking apart a unit. The infringement-triage skill in Anthropic's ip-legal plugin (claude-for-legal repository) handles both in trade secret mode.

For inadvertent disclosure it asks two questions: was the disclosure made by a person with a duty, and did the recipient know or have reason to know of the breach? For reverse engineering, it treats the practice as a defense only if the means were lawful, and it has Claude flag whether reverse engineering is plausible on the facts. Counsel runs `/ip-legal:infringement-triage` as the accused party and gets both issues as flags, with no finding either way.